Wen uses Claude Code every day in her main repository and is preparing a workshop on the Python Claude Agent SDK. She expects to run dozens of throwaway prompts about haiku and tool names, and she does not want them mixed in with the conversations she relies on for work.

A dedicated working directory handles this. The `cwd` option of `ClaudeAgentOptions` names the project directory that a conversation belongs to, and transcripts are filed under `~/.claude/projects/` according to it. Giving demo runs their own `cwd` keeps their sessions isolated from her real Claude Code sessions.

```python
import os
from pathlib import Path
from claude_agent_sdk import ClaudeAgentOptions

DEMO_DIR = str(Path("session_browser_demo").resolve())
os.makedirs(DEMO_DIR, exist_ok=True)
opts = ClaudeAgentOptions(cwd=DEMO_DIR)
```

In a notebook, that relative path resolves against the kernel's working directory, so Wen prints `DEMO_DIR` to confirm where it points.